Planning which ranges to read through the Google Sheets API, and debugging authorized reporting when values, formulas, or ranges differ, are tasks assigned to one skill in a Claude marketplace plugin from Automations.app. The plugin is Google Sheets Skills - Automations.app, which lists 12 skills in total, and the skill covering this API work is named `google-sheets-api-read-planning`.